`resource` is an option of the `AnthropicFoundry` constructor in `@anthropic-ai/foundry-sdk`, the TypeScript SDK that accesses the Claude API via Microsoft Azure AI Foundry. It takes the name of your Foundry resource as a string, such as `'example-resource'`. The option is passed in the API key setup and in the Azure AD token provider setup alike.

```ts
const client = new AnthropicFoundry({
  apiKey: process.env.ANTHROPIC_FOUNDRY_API_KEY,
  resource: 'example-resource', // your Foundry resource name
});
```